**Filtering reasoning from before a handover**

When another model takes over a streamed Claude API response after a refusal, the reasoning produced ahead of the final handover doesn't go into the next request. That covers ordinary and redacted thinking, and also the text that some responses place between tool calls. Plain `text` blocks are different and are kept. For server-side fallback (beta), the filter is: before the last `fallback` block, drop `thinking`, `redacted_thinking` and `connector_text`, the last being the block for that between-call text.